**Q: Sybill for Claude only covers call data, correct?**

No, the claim is wider than calls. Sybill's listing in the Claude marketplace names three places where sales signals live: calls, emails and CRM (the customer relationship management system). It describes those signals as fragmented and says that Sybill unifies them "into a single coherent picture that Claude can reason over." By Sybill's account, then, the plugin's role is to combine email and CRM signals with call signals, and Claude's role is to reason over the combined view when you ask about sales conversations, deals or pipeline.